**If I interrupt my polling thread, is that how a batch gets aborted?** *Our Java app has a Stop button that currently just breaks out of the loop that checks a Claude Message Batch.*

Breaking the loop only ends your status checks, because the Message Batches API processes requests asynchronously. To stop the batch itself, have the button call `cancel` with the batch ID through the Claude Java SDK:

```java
MessageBatch canceled = client.messages().batches().cancel(batch.id());
System.out.println(canceled.processingStatus()); // canceling
```

The call returns a `MessageBatch`, and its `processingStatus()` reads `canceling`, which your interface can display. `processingStatus()` returns a class rather than a Java enum, so use `equals` for any comparison. When you later read results, a canceled request appears through `response.result().canceled()`.